**Remove** is the confirmation button in the Claude Console for taking a saved test user off a Linked billing app (Claude Platform OAuth, beta). The steps are:

1. If the **Settings** tab has unsaved changes, click **Save changes** or **Discard**. Removal is blocked until you do.
2. Remove the person's address from the **Test users** list.
3. When the Console asks, click **Remove**.

You don't need to click **Save changes** afterward.